Scheduled tasks are the Claude Code feature for automating work, covering schedules, triggers, and management of the tasks. The feature includes the scheduled tasks that Claude creates from a project, which is one ongoing conversation where Claude coordinates a stream of related work by starting a thread for each task. Projects are in public beta on Pro, Max, Ultra, Team, and Enterprise plans.